Half of a garden center's plant care sheets were refreshed on Tuesday, and the other half were left untouched. The developer suspects a crash in the weekly job and goes looking for a failed start, but the job started normally.

The job is a scheduled deployment in Claude Managed Agents (beta) with a `budget`, the per-run spending cap whose amount is given in cents. A session launched by such a deployment acts like any other budgeted session: once its own list cost reaches the cap, it pauses with `budget_reached`. Only that session's cost counts, and earlier runs do not eat into its allowance.

The place to look is the session. The deployment run record gives the `session_id`, and the session's events are available through the event stream or webhooks. The cap of an existing session is changed through the session itself, while updating the deployment's budget affects later runs.